The formula `⌈width / 28⌉ × ⌈height / 28⌉` gives an image's cost in visual tokens on Claude. Claude processes images in patches instead of pixels, and each 28×28-pixel patch is one visual token; both divisions round up. A 200x200 px image comes to 8 × 8, or 64 tokens. At 1000x1000 px the result is 1,296, and at 1092x1092 px it is 1,521. None of these three sizes is resized on the standard tier or on the high-resolution tier of Claude 4.7 and later models.